**Is there automatic downscaling for desktop captures?**

There isn't. An image from a high-resolution display keeps whatever size your driver gave it, and the Claude API turns away any image that exceeds the model's limits. A driver, the developer-supplied code that operates the desktop, has to return images that already fit. This holds in both the Python SDK and the TypeScript SDK for the beta computer toolset, whose image-returning tools are `screenshot` and `zoom`.